**Hard image limits cannot be bypassed**

An image longer than 8,000 px on its longest side is rejected by the Claude API, and requests with many images face a tighter limit for each image. These checks stand apart from the choice between automatic resizing and a resize error. That choice also has no effect on orientation correction, format conversion or padding. The option in question is `oversized_image`, found in the `transformations` field of a Messages API image block.